"Beyond the basics with Claude Code" is a session from the San Francisco edition of Code with Claude, listed on claude.com. According to its description, the session covers the mechanics that separate basic Claude Code use from real leverage. Four topics are named: doing CLAUDE.md well, wiring tools in with MCP, packaging team knowledge as skills, and using auto mode safely.